Tomasz asks Claude Code to find where a function is defined. The first lookup hangs for a while, and then later lookups come back instantly with an error that says `is still starting`. He wonders whether his plugin's language server has crashed.

The message reflects how Claude Code treats a plugin's LSP server, the program that supplies diagnostics and code navigation, when its entry in `.lsp.json` or `lspServers` has no `startupTimeout`. With that field unset, requests wait for the server. If startup runs longer than `requestTimeout`, which is `60000` milliseconds when not set, Claude's LSP tool calls return the `is still starting` error right away, and they keep doing so until the server is ready.

To have requests wait through the whole startup, Tomasz can set `requestTimeout` higher than the time his server takes to answer the initialize request.